Two questions settle how to supply a picture for Claude vision: where is it, and how often will it be needed? A logo that many requests will reuse is best uploaded to the Files API and cited by its `file_id`. A photo already hosted online can be given as a URL reference. An image that should travel within the request body is sent base64-encoded. The platform can override both answers, since Claude Models on Google Cloud (Google managed) and Amazon Bedrock accept nothing but base64.